Custom instructions for @Claude, the free text appended to Claude's system prompt, are concatenated at runtime in a set order. The `config-guide` skill of the claude-tag-troubleshoot plugin gives it as:

```
org-level agent  →  workspace agent scope  →  channel agent scope  →  each bound profile's addendum
```

The org-level agent's text comes first, followed by the workspace scope's and then the channel scope's. The instructions addendum from each bound identity profile comes last.